**The object hierarchy of the Zoom Video SDK for Linux**

The Zoom plugin, a partner-built Claude plugin in Anthropic's knowledge-work-plugins repository, includes a video-sdk skill that describes the Zoom Video SDK for Linux as a hierarchical singleton pattern. One root object sits at the top, and the other objects are reached by calling getters downward from it. According to the skill, understanding this hierarchy is the key to navigating the entire SDK.

Level 1 is the root, the `IZoomVideoSDK` singleton. A program obtains it with one call, and `initialize()`, which takes a `ZoomVideoSDKInitParams`, must run before any other SDK operation.

```cpp
IZoomVideoSDK* video_sdk_obj = CreateZoomVideoSDKObj();
```

Level 2 has two branches. The first is session info, an `IZoomVideoSDKSession` returned by `getSessionInfo`. That branch continues downward: Level 3 holds the `IZoomVideoSDKUser` objects, and Level 4 holds each user's `IZoomVideoSDKRawDataPipe`, obtained through `GetVideoPipe` or `GetSharePipe`.

The second branch consists of the feature helpers, each fetched from the singleton by its own getter: `getAudioHelper`, `getVideoHelper`, `getShareHelper`, `getChatHelper`, `getRecordingHelper`, `getLiveStreamHelper`, `getLiveTranscriptionHelper`, `getCmdChannel`, `getPhoneHelper`, `getCRCHelper`, `getWhiteboardHelper` and `getSubSessionHelper`. One getter breaks the naming pattern, since `getCmdChannel` returns an `IZoomVideoSDKCmdChannel` and neither name ends in "Helper".

Grouped under the feature helpers are three settings helpers. `getAudioSettingHelper` returns `IZoomVideoSDKAudioSettingHelper`, `getVideoSettingHelper` returns `IZoomVideoSDKVideoSettingHelper`, and `getShareSettingHelper` returns `IZoomVideoSDKShareSettingHelper`.